`option.WithTracerProvider` and `option.WithoutOpenTelemetry` can both appear in one Go program, each on its own Anthropic Go SDK client. The first gives a client an OpenTelemetry tracer provider, the object that creates spans, so that client is traced. The second builds a quiet client with OpenTelemetry off. The two clients exist side by side, and the program picks one for each Claude API call.

```go
client := anthropic.NewClient(option.WithTracerProvider(provider))
quietClient := anthropic.NewClient(option.WithoutOpenTelemetry())
```